**Q: Datadog joined Claude Marketplace as a security listing, correct?**

No. Anthropic's Claude changelog entry of November 4, 2026 placed Datadog under development infrastructure, together with Netlify. Those two were the development infrastructure partners named among the new listings in Claude Marketplace, where teams find partner tools and services to get more from Claude. The security group in that announcement was a separate set of companies: Chainguard, Checkmarx, Cyera, Rubrik, and Tanium. Datadog and Netlify arrived as part of an expansion that also covered creative and productivity work and brought the Marketplace to over 25 partner agents and products.